Someone taking over a customer account might one day understand its full context instantly, "as if you've been serving them for years." A new hire might need only a few summaries to be up to speed on everything they need to know. These two scenarios illustrate a vision of AI reshaping onboarding and knowledge transfer in organizations, put forward in a Claude case study by tl;dv's co-founder and CEO, Raphael Allstadt.